`read_network`, an optional member of the browser use tool (`browser_toolset_20260801`) on the Claude API, answers with text in which every line is one request: method, URL, status, MIME type, and timing. Its sibling `read_console`, also optional, gives one line for each log, warning, or error entry. Both members are disabled by default, and neither repeats history. A call covers only the entries that have accumulated since the previous read of that tab.